Ingrid runs a small translation agency and wrote a Python agent that works through a large backlog of product listings, calling tools for each one. Partway through the batch, the conversation grows so long that it reaches the typical 200k token context limit, and the job cannot go on.

Automatic context compaction in the Anthropic Python SDK addresses this. When token usage passes a threshold that Ingrid configures, the SDK compresses the conversation history, and the task can continue beyond the typical 200k token limit. The Claude Cookbook recipe "Automatic context compaction," published November 24, 2025, teaches this through the `compaction_control` parameter and requires Anthropic SDK 0.74.1 or later. If Ingrid's agent runs on Opus 4.6, the recipe recommends server-side compaction instead, since it needs no SDK-level configuration.